**Worked example: changing which workspaces a service account has in the Claude API**

An administrator wants to attach a workspace to an existing service account, check the result, and later detach a workspace. The Claude API provides three endpoints for this, all nested under the service account's path, where `{service_account_id}` stands for the account's identifier and `{workspace_id}` for the workspace's identifier.

Before calling anything, the administrator obtains an OAuth access token with the `org:admin` scope. One route is the login command below, and the other is a workload identity federation (WIF) rule. An Admin API key is not an option, because these endpoints do not accept it.

```
ant auth login --scope org:admin
```

To add the workspace, the administrator sends a POST to the account's `workspaces` path:

```
POST /v1/organizations/service_accounts/{service_account_id}/workspaces
```

Checking the outcome uses the identical path with a different method. A GET returns the workspaces for that service account:

```
GET /v1/organizations/service_accounts/{service_account_id}/workspaces
```

When a workspace should come off the account, the administrator names it in the path and uses DELETE:

```
DELETE /v1/organizations/service_accounts/{service_account_id}/workspaces/{workspace_id}
```

Of the three calls, removal is the only one whose path includes `{workspace_id}`. Adding, listing and removing each carry the same `org:admin` OAuth token requirement.